**Pattern: return the context edit and its beta from one Go function**

*Problem.* A service on the Claude API lets each deployment choose, through a setting, between compaction and clearing old tool results. Both are beta features in the Anthropic Go SDK, and they need different beta names. If the edit is chosen in one place and `Betas` is set in another, a clearing edit can end up paired with `compact-2026-01-12`, which is the beta for compaction. Clearing requires `context-management-2025-06-27`.

*Solution.* Produce the two values together:

```go
func contextEdit(mode string) (anthropic.AnthropicBeta, anthropic.BetaContextManagementConfigEditUnionParam) {
    if mode == "compact" {
        return "compact-2026-01-12", anthropic.BetaContextManagementConfigEditUnionParam{
            OfCompact20260112: &anthropic.BetaCompact20260112EditParam{},
        }
    }
    return anthropic.AnthropicBetaContextManagement2025_06_27, anthropic.BetaContextManagementConfigEditUnionParam{
        OfClearToolUses20250919: &anthropic.BetaClearToolUses20250919EditParam{
            Trigger:      anthropic.BetaClearToolUses20250919EditTriggerUnionParam{OfInputTokens: &anthropic.BetaInputTokensTriggerParam{Value: 30000}},
            Keep:         anthropic.BetaToolUsesKeepParam{Value: 3},
            ClearAtLeast: anthropic.BetaInputTokensClearAtLeastParam{Value: 5000},
        },
    }
}
```

The caller, holding an `anthropic.BetaMessageNewParams` named `params`, places each value where it belongs:

```go
beta, edit := contextEdit(mode)
params.Betas = []anthropic.AnthropicBeta{beta}
params.ContextManagement = anthropic.BetaContextManagementConfigParam{
    Edits: []anthropic.BetaContextManagementConfigEditUnionParam{edit},
}
```

*Notes on the branches.* The compaction branch is complete as written, because an empty `BetaCompact20260112EditParam` is enough to switch compaction on once its beta is sent. The clearing branch sets `Trigger`, `Keep` and `ClearAtLeast`; 30000, 3 and 5000 are example values that a deployment can replace.

*Extending it.* The SDK has another edit type, `BetaClearThinking20251015EditParam`, which is also listed in the `Edits` slice of `BetaContextManagementConfigParam`. A branch for it would return the same beta as the tool-result branch, `context-management-2025-06-27`, and not the compaction beta.